**Where Windows administrators should keep Claude Code managed settings**

Administrators who keep Claude Code's managed settings on Windows should move them to `C:\Program Files\ClaudeCode\managed-settings.json`, because the earlier location, `C:\ProgramData\ClaudeCode\managed-settings.json`, was deprecated. Windows users who install through winget, the Windows Package Manager, gained support as well, with automatic detection and update instructions. The deprecation and the winget support both belong to Claude Code version 2.1.2.